A task sent to a wedding-planning app's seating-chart agent produces neither output nor an error. The agent's commands are supposed to run on a rented server, and the developer wonders whether anything there is listening.

With a Claude Managed Agents self-hosted environment (beta), a session stays queued rather than failing when no worker is connected. The worker is the process on her server that polls the environment's queue, and the queue stats show whether one is polling. On the Claude API, she checks from her own machine with `ANTHROPIC_API_KEY` set to her Claude API key, not the environment key the worker uses. In Python:

```python
import anthropic

client = anthropic.Anthropic()

stats = client.beta.environments.work.stats(environment_id)
print(f"workers_polling={stats.workers_polling}")
```

`environment_id` holds the environment's ID. A `workers_polling` value of at least 1 confirms the connection. If it stays at 0, the worker needs troubleshooting.